Three in-house functions back a ski resort's operations assistant: lift status, snow depth and staffing. When the agent asks for one, the resort's TypeScript code must know which function, with which arguments, and how to tie the reply to the request. In Claude Managed Agents (beta), the `agent.custom_tool_use` event supplies all of it. `name` picks the tool, `input` holds the arguments, and `id` goes back as `custom_tool_use_id` in the `user.custom_tool_result`. A fourth field, `evaluated_permission`, gates execution: the loop that follows dynamic workflow runs executes the tool only when it is `"allow"`.

```typescript
case "agent.custom_tool_use": {
  if (event.evaluated_permission !== "allow") break;
  const result = await callTool(event.name, event.input); // your function
  await client.beta.sessions.events.send(session.id, {
    events: [{
      type: "user.custom_tool_result",
      custom_tool_use_id: event.id,
      content: [{ type: "text", text: result }],
    }],
  });
  break;
}
```

Production code also catches `Anthropic.BadRequestError` around the send, and gives calls marked `ask` a separate branch.